# Worked example: adding a page with the Framer plugin for Claude

Suppose a designer maintains a studio website built in Framer and wants a new services page. The Framer plugin for Claude handles this kind of request from a chat.

The designer starts by connecting her Framer account, then shares the link to the studio's project. Her first message describes what she wants built: "Create a services page that uses our existing styles and components." Building pages from existing styles and components is one of the abilities that the plugin's Claude marketplace listing claims.

Her follow-up requests draw on the other abilities in that listing. She asks for a layout adjustment on the new page, then for updated copy in its introduction, and then for a change to one of the site's CMS (content management system) collections.

Claude works with the nine tools that the plugin provides: `list_workspaces`, `list_projects`, `open_project`, `create_project`, `read_docs`, `view_image`, `create_upload_url`, `exec` and `submit_feedback`.

Two decisions remain with the designer. One concerns refinement: she can continue iterating with the agent in the chat, or she can open Framer to review the page and refine it in the visual editor. In this example she opens the editor and makes a small adjustment by hand. The other concerns release: once she is ready, she can publish the changes herself or ask the agent to do it. She returns to the chat and asks the agent to publish them for her.